**Streaming thinking summaries, LiteLLM, and waiting clients on Claude Sonnet 5.6**

Streamed thinking summaries, LiteLLM, and clients that wait for text are the three setups that trigger one step in a Messages API migration to Claude Sonnet 5.6. The step is to show progress and avoid timeouts. Any one of the three is enough to make it relevant, and it appears on the checklist for every starting model, including Claude Sonnet 5.5.